**Q: Check the stop reason first, or save the assistant reply first? Python agent on Claude Fable 5.1.**

Save first, then check. The loop runs under `while True`. After each call it appends `response.content` as the assistant turn exactly as returned, thinking blocks included, and only then exits if the stop reason is anything other than `"tool_use"`:

```python
while True:
    response = client.beta.messages.create(
        model="claude-fable-5-1",
        max_tokens=16000,
        betas=["mid-conversation-system-clear-at-2026-08-21"],
        tools=tools,
        messages=messages,
    )
    messages.append({"role": "assistant", "content": response.content})
    if response.stop_reason != "tool_use":
        break
    # run the tools, then append their results as the user turn
```

In this order the final reply also lands in the history. The `betas` entry enables turn-scoped system messages (beta), which carry per-turn reminders such as a tool-batching nudge.